**Q: If a launch step breaks halfway, how does the launch-your-agent skill avoid creating a second copy of my agent when it tries again?**

A: It tracks state in a file called `IDS.env`. Anthropic's launch-your-agent skill tells Claude to write every id returned by Claude Managed Agents into that file immediately. Each launch step then reads `IDS.env` first and skips objects that already exist, so a failed step can be re-run without creating duplicates. The file is loaded between `set -a` and `set +a` so that child processes, such as Python parsers and scripts, can see the variables:

```bash
echo "AGENT_ID=..." >> IDS.env
set -a; source IDS.env; set +a
```